**Break-even analysis: when prompt caching pays off on Claude Mythos 5**

Writing a prompt prefix to the cache costs more than sending it as ordinary input, and reading it back costs less. Four input-side rates for Claude Mythos 5, a model limited to organizations verified by Anthropic, determine where the saving begins (MTok means one million tokens):

| Operation | Rate | Cost for a 200k-token prefix |
| :-- | :-- | :-- |
| Base input | $10 / MTok | $2.00 |
| 5-minute cache write | $12.50 / MTok | $2.50 |
| 1-hour cache write | $20 / MTok | $4.00 |
| Cache read | $1 / MTok | $0.20 |

Assume the first request writes the prefix and every later request reads it from the cache.

| Requests | No cache | 5-minute cache | 1-hour cache |
| :-- | :-- | :-- | :-- |
| 1 | $2.00 | $2.50 | $4.00 |
| 2 | $4.00 | $2.70 | $4.20 |
| 3 | $6.00 | $2.90 | $4.40 |

The 5-minute cache is ahead after a single read, while the 1-hour cache needs two. Output tokens, billed at $50 / MTok, are left out because they are the same in each column.

The read rate in these tables is 10% of base input, and that percentage does not carry over to every model. It is 2.5% on Claude Fable 5.1, Fable 5.2, Mythos 5.1 and Mythos 5.2, and 5% on Claude Sonnet 5.5, Sonnet 5.6, Opus 5.5 and Opus 5.6, so the calculation must be repeated with each model's own prices.

A separate discount comes from the Batch API, which takes 50% off base input and output. For Claude Mythos 5 that means $5 and $25 per million tokens.